# Code review: one request body shared across Opus versions

A pull request lets a shell script call the Claude Messages API over raw HTTP with a model chosen at run time. The candidates are Opus 4.8, Claude Opus 5 and Claude Opus 5.6. Apart from the `model` field, every call sends this body:

```json
{
  "max_tokens": 16000,
  "messages": [{"role": "user", "content": "What is 27 * 453?"}]
}
```

**Comment 1: the missing `thinking` field changes meaning.** On Opus 4.8, as on Opus 4.7, this body runs with no extended thinking. On Claude Opus 5, thinking is on by default, and the same body runs adaptive thinking just as if `{"type": "adaptive"}` had been sent.

**Comment 2: the missing effort also varies.** Claude Opus 5 defaults `output_config.effort` to `high`. Claude Opus 5.6 defaults it to `medium`, as do Claude Sonnet 5.6 and Claude Opus 5.5, and effort is the control for thinking depth on those three models.

**Comment 3: the proposed off switch is not portable.** The author suggested adding `"thinking": {"type": "disabled"}` behind a flag. Claude Opus 5 takes that value only up to effort `high`; combined with `xhigh` or `max`, it produces a 400. Claude Opus 5.6 rejects it at all effort levels.

**Requested change.** State both settings, placing `display` within `thinking` and `effort` within `output_config`. For Claude Opus 5.6 the body becomes:

```json
{
  "model": "claude-opus-5-6",
  "max_tokens": 16000,
  "thinking": {"type": "adaptive", "display": "summarized"},
  "output_config": {"effort": "high"},
  "messages": [{"role": "user", "content": "What is 27 * 453?"}]
}
```

It is sent to `https://api.anthropic.com/v1/messages` with the headers `Content-Type: application/json`, `x-api-key` and `anthropic-version: 2026-10-21`.